A team that has declined to pay for another agent turn can still learn a good deal about a finished run. They can see which stages it had, what each worker was handed at the start, and which system prompts were written for agents created by the plan. In a Claude Managed Agents (beta) dynamic workflow run, those three items are the phases in `workflow_run.created`, each thread's first input, and the `system` of each workflow-defined agent. All three are read without a paid turn, which separates them from the text of the workflow, available only from the agent that wrote it.